Instacart's plugin in the Claude marketplace provides two tools, listed on its page under the heading "Tools":

- `cart`
- `search_products`

These are the only tools that the listing names. The same page describes the plugin as a way to find nearby stores, check product availability, and turn meal ideas and recipes into delivered groceries.